Belonging to AWS account `804820989669` is not enough to assume a role on a customer-held Amazon S3 bucket set up for Enterprise Frontier Safeguards (EFS). The caller must also be a role named `anthropic-storage-broker-*`, sit in Anthropic's AWS organization (`aws:PrincipalOrgID`), present the stack's own `sts:ExternalId`, and carry an `sts:SourceIdentity` that the target role accepts. If any one check fails, the `sts:AssumeRole` grant does not apply. Anthropic's CloudFormation template repeats these checks in the trust policies of the ingest, read, maintenance, media-erasure and verify roles, in a statement named `AnthropicRolesAssumeWithExternalIdAndPurpose`.